**Q: "Class not found" on the tool confirmation params, Managed Agents, PHP. I guessed it sat under `Anthropic\Beta\Agents`. Correct import and arguments?**

It lives in the sessions events namespace of the Anthropic PHP SDK, not the agents one:

```php
use Anthropic\Beta\Sessions\Events\ManagedAgentsUserToolConfirmationEventParams;

$confirmation = ManagedAgentsUserToolConfirmationEventParams::with(
    result: 'deny',
    toolUseID: $event->id,
);
```

The `with()` call takes two named arguments. `result` is your decision, `'allow'` or `'deny'`. `toolUseID` is the `id` of the paused `agent.tool_use` or `agent.mcp_tool_use` event from the Claude Managed Agents stream. Put the object in the `events` list of `$client->beta->sessions->events->send()`. The snippet assumes SDK 1.0.0 or later, since older versions want a `type:` argument on most `::with()` calls.